Someone at a clothing retailer uploaded last year's price sheet, and an agent is now relabelling products through four scripts at once. The operations lead needs one button that halts everything. The developer's current version sends the agent a polite note asking it to stop.

A note is a `user.message` event, and an agent might not act on a request to end a script. Claude Managed Agents offers a firm stop for sessions with async tools (a beta feature, header `managed-agents-2026-04-01`): the `user.interrupt` event. It ends every open script of the threads that it reaches and closes their open calls.

The scope is the set of threads that the interrupt reaches, so the developer should confirm which threads those are. The event isn't selective within those threads, which suits an emergency button but not the cancellation of a single script.